Some `git` marketplace addresses can be blocked by host in Claude Code but not allowed by host. These are addresses that lack a scheme such as `https://` and also don't follow the `user@host:path` form. The blocklist, `blockedMarketplaces`, extracts hosts from more forms and may match them, whereas the allowlist, `strictKnownMarketplaces`, finds no host and matches nothing. Versions earlier than v2.1.234 were looser, with the allowlist matching certain forms that git doesn't consider SSH addresses. The entry type concerned in both managed keys is `hostPattern`, a regex over the marketplace host.